**Worked Example: One Email Through the Internal-Investigation Skill**

This hypothetical follows the instructions of the internal-investigation skill in the employment-legal plugin, from Anthropic's claude-for-legal GitHub repository.

An attorney with two open investigations pastes a set of emails. Pasting documents triggers the "Add data" mode (Mode 2), just as `/employment-legal:investigation-add` or the phrase "add to the [matter] investigation" would. Because more than one investigation folder exists, Claude is to ask which matter the emails belong to. The material is plainly a document batch, so there is no need to ask whether it is interview notes, attorney notes or observations, or an Upjohn warning confirmation.

Suppose one email was written by the respondent during the key conduct timeframe, names the complainant, and says "don't put this in writing." It is tested against the pull criteria, the skill's tests for adding a document to the log:

- **Criterion 1 is met**, since the email names a party. Parties are the complainant, the respondent, and witnesses named in prior log entries.
- **Criterion 2 is met**, since a party authored it in the key timeframe. Receipt by a party would also count.
- **Criterion 3** depends on whether it contains allegation-related keywords, a list drawn from intake and prior entries and updated as accounts bring up new terms.
- **Criterion 4 is met**, since the phrase is one of the skill's examples of an explicit or implicit admission, alongside "I shouldn't have," "I know how this looks," and "delete this."

The email is appended to `log.yaml`. Its `entry_type` and `source_type` are both document, `date_of_event` holds the date of the event and not the logging date, and `quote` carries the phrase verbatim. The entry also takes `entry_id`, `date_logged`, `source`, `issues`, a `significance` of high, medium or background, a 2-5 sentence `summary`, `contradicts_entry`, `corroborates_entry`, `credibility_note`, `pull_criterion`, and `privilege: attorney-work-product`.